**Q: Our app routes requests to more than one Claude model, but `/claude-api hillclimb` only iterated on one of them. Do I have to redo the whole loop for the others?**

The whole loop, no. One more run per model, yes. When the artifact you improved against the eval will serve more than one model, do a second-model check: re-run the winning version once on each of the other models before recommending it.

Report the numbers per model. Failures are model-dependent, so a win measured on one model doesn't transfer to another by default. The check is tied to that multi-model condition, so it applies to your setup because the same artifact will serve several models.